**Q: I restart my notebook constantly and I'm a bit worried. Will the summary-indexed database from the Claude RAG cookbook send every chunk to Voyage AI again each time I load it?**

It won't, as long as the saved pickle file is still there. In the Claude Cookbook retrieval augmented generation (RAG) guide, published July 2, 2024, the Python method `SummaryIndexedVectorDB.load_data` makes two checks first. If embeddings and metadata are already in memory, it returns immediately. If the pickle file at `self.db_path` exists, it loads that file with `load_db()` and returns.

```python
if self.embeddings and self.metadata:
    print("Vector database is already loaded. Skipping data loading.")
    return
if os.path.exists(self.db_path):
    print("Loading vector database from disk.")
    self.load_db()
    return
```

Only when both checks fail does it read the data file and call Voyage AI for embeddings.